**Early warning before Claude Tag's monthly limit**

A finance manager worries that her team will be cut off during month-end close, so she keeps asking the admin how much of the allowance for Claude in Slack remains.

Claude Tag, the Slack form of Claude, can give its own warning before a spend limit is reached, and the opening words show which limit is approaching. In each, N is the percentage used:

* Organization limit: "Heads up — your organization has used N% of its monthly Claude Tag spend limit."
* Channel limit: "Heads up — this channel has used N% of its monthly Claude Tag spend limit."

The later message, "You've reached a Claude Tag spend limit," reads the same for both caps, so the heads-up is more specific. When she sees one, she can ask the organization's Claude admin to raise the limit at `claude.ai/admin-settings/usage/claude-tag`.